**Q: Every answer I find for the Claude Code `ENOTEMPTY` npm error uses `rm -rf`, but I'm on Windows. What's the PowerShell version?**

One command in Windows PowerShell removes both the Claude Code package directory and any leftover `.claude-code-*` temp directories:

```powershell
Remove-Item -Recurse -Force "$(npm root -g)/@anthropic-ai/claude-code", "$(npm root -g)/@anthropic-ai/.claude-code-*"
```

Before running it, read the `npm error path` line in the error, which names the directory npm couldn't move. The command assumes that directory sits under the global package directory printed by `npm root -g`. When it doesn't, delete the directories named in the error instead. Next, reinstall with `npm install -g @anthropic-ai/claude-code@latest`, or on npm 12 use the native installer or the `allow-scripts` fix.